**Q: I'm on an ops rotation and I'm tired of flipping between dashboards and a noisy alert channel. Can Claude Tag help with that, or is it only for answering questions?**

Claude Tag can watch monitoring dashboards and alert channels from Slack, and this use is aimed at operations and on-call teams. It works in two ways: Claude checks your dashboards on a schedule, or it investigates alerts as they arrive. The goal is that your team sees one line per issue. You set it up by posting a message that mentions `@Claude` in the channel that receives the alerts. That channel needs a Monitoring connection, such as Datadog, Sentry or PagerDuty, so that Claude can read dashboards and alert state.